Most teams that run Claude Managed Agents (beta) sessions in a `self_hosted` environment need one component that watches the queue, prepares each session and executes its tool calls without extra wiring. Three helpers with differing degrees of control exist in the SDKs for Python, TypeScript and Go. The end-to-end one, which spares you from building the `AgentToolContext` or the toolset by hand, is `EnvironmentWorker`. Pick it unless your code has to decide how each claimed session is handled, or has already claimed the work and only needs tools run.